A developer who retrieves a user profile from the Claude API and looks for a flag showing that it's connected to the end customer's Anthropic organization won't find one, because no such field exists. User profiles identify each end customer's traffic through a platform. The end customer can confirm the connection by looking in Anthropic's Verification Portal at `portal.anthropic.com`, where the profile appears under **Linked accounts**.